**Tinydot plugin: questions about where to work and which command to use**

*What does the plugin do?*
Tinydot, available as a plugin in the Claude marketplace, covers writing, editing, reviewing and customizing tinydot sites.

*Does the work have to happen on a Mac?*
No. One route uses the tinydot folder on the user's Mac. The other uses the tinydot connector, the plugin's link to mcp.tinydot.com, which the listing presents as usable anywhere.

*What if the tinydot folder is not on the computer at hand?*
The plugin's tinydot-sites skill exists for this case. A person using Claude on the web, on a phone or in Cowork may want to work on their tinydot sites without the folder present, and tinydot-sites then makes and changes those sites by way of the tinydot connector.

*Which command starts a new page, and which changes an old one?*
Those are two separate slash commands. Use /draft to create a new page in a tinydot site. Use /edit when the page is already part of the site and needs changing.

*How can someone find a site's address or size?*
The /sites command produces a list of tinydot sites that includes each one's URL and its page count.

*Is there a way to check content quality?*
The /review command does this: it reviews a site's content for issues and for improvements.